**When a self-hosted sandbox worker fetches an agent's skills or reports a tool result, which permission gets checked? This is Claude Models on Google Cloud (Anthropic managed).**

Those calls fall outside `environments.processWork`, the Google Cloud IAM permission for polling and handling work items. Running a session takes further permissions, for example:

* `skills.get` to download the agent's skills
* `sessions.get` to read the session and its events
* `sessions.update` to send tool results

These three are examples, so don't treat them as the complete set. The predefined roles `roles/claude.user` (Claude User) and `roles/claude.admin` (Claude Admin) both include everything a self-hosted sandbox worker needs. Each API route requires one permission, and a caller that lacks it receives an HTTP 403 error.